Samuel, an engineering manager, has limited time and wants to see which security findings on a pull request deserve attention first. He also wants to know what Claude is permitted to do while producing them.

Claude Code Action's solutions guide covers both in its security review example. The prompt ends with a five-level severity scale and a reporting instruction:

```
Rate severity as: CRITICAL, HIGH, MEDIUM, LOW, or NONE.
Post detailed findings with recommendations.
```

Three tools are allowed through `claude_args`:

```yaml
claude_args: |
  --allowedTools "mcp__github_inline_comment__create_inline_comment,Bash(gh pr comment:*),Bash(gh pr diff:*)"
```

`mcp__github_inline_comment__create_inline_comment` creates inline comments for code-specific feedback, `Bash(gh pr comment:*)` covers comments on the pull request, and `Bash(gh pr diff:*)` allows the `gh pr diff` command. The guide describes the expected output as detailed security analysis with prioritized findings, which lets Samuel start with anything rated CRITICAL.